The `breakdown-to-next-report` skill in Anthropic's Claude for Manufacturing plugin has no required connector, and it runs even when there is no sensor data at all. If a CMMS (computerized maintenance management system) connector is available, the skill reads assets, history and PM (preventive maintenance) plans from it; Limble is the worked example. It also reads a historian export, meaning recorded sensor data, and photos that have been uploaded.